**401 messages in the Claude for M365 chat pane**

The 401 error text in the chat pane of the Claude for M365 Office add-ins varies with the third-party platform connection:

- LLM gateway: "Your organization's gateway didn't allow this request (HTTP 401)."
- Microsoft Foundry: "Your organization's Foundry setup didn't allow this request (HTTP 401)."
- Vertex AI with `gcp_base_url`: "Your organization's Vertex gateway didn't allow this request (HTTP 401)."
- Other connections: "Authentication failed. Please sign out and sign back in."

All four indicate an invalid or expired auth token.